Lucía maintains an integration that sends inference requests through one Claude workspace. A colleague mentions that calls to this workspace now have to say which profile they are for, and she wants to know when that began and which profile is meant.

The place to look is the Compliance API activity feed. A `platform_workspace_user_profile_attached` activity records that a user profile was attached to a workspace. The consequence of the attachment is that inference requests served by that workspace must name that profile.

```
GET /v1/compliance/activities?activity_types[]=platform_workspace_user_profile_attached
```

Lucía matches `workspace_id` against her workspace and reads `user_profile_id`, the tagged ID of the attached profile. That is the profile her requests need to name. The optional `created_at` field dates the activity. A page can hold fewer than `limit` activities while `has_more` is `true`, so she keeps paging until `has_more` is `false`.